# Troubleshooting no-match results and missing owners in policy-diff

The `policy-diff` skill in the regulatory-legal plugin (Anthropic's claude-for-legal repository) reads its policy library index, the list of a company's policies, locations and owners, from this file:

```
~/.claude/plugins/config/claude-for-legal/regulatory-legal/CLAUDE.md
```

The skill has Claude sort each regulatory requirement as a direct hit (a policy explicitly covers the topic), an indirect hit (a related policy exists and this is a new sub-issue) or no match (nothing addresses it, and the gap is "policy doesn't exist"). These steps cover what to do when matches or owners are absent.

1. **Check whether the library is empty.** With an empty library, every requirement is flagged "no policy match" by default, and the output says so. Add the policies by editing the file above or by running the command below, then re-run the diff.

```
/regulatory-legal:cold-start-interview --redo
```

2. **Handle the remaining no-match requirements.** These appear separately under "New policy needed" with three options. The team can draft a new policy, with whoever owns the closest topic as suggested owner. It can add a new section to an existing related policy. It can also determine that no policy is needed because the compliance is one-off rather than ongoing.

3. **Fill in missing owners.** When a matched policy lacks an owner, the Owner cell in the summary stays blank and the output lists the policies concerned. Assign owners with the same command or by editing the policy library in CLAUDE.md, which allows the `gap-surfacer` skill to route the gaps.

Once the library has policies and their owners are set, the skill tells Claude to make no mention of config.